Leila maintains a debate club's video page. It has one big frame and a row of thumbnails, but a moderator has to click a name each time a different student starts talking. She wants the big frame to follow the conversation by itself.

The Custom Video guide in the partner-built Zoom plugin, part of Anthropic's knowledge-work-plugins GitHub repository, does this with a Zoom Video SDK event named `active-speaker`:

```javascript
client.on('active-speaker', (payload) => {
  if (payload.userId) {
    speakerView.setActiveSpeaker(payload.userId);
  }
});
```

In this code `client` is the Video SDK client, and `speakerView` is an instance of the guide's `SpeakerView` class, whose `setActiveSpeaker` method renders one user in the main video and updates the thumbnail strip. The handler acts only when `payload.userId` is present. When it is, the ID goes to `setActiveSpeaker`, and the main video switches without a click.